**Plugging an in-house token service into the SDK**

*We get Google access tokens from an internal broker. Where do I hook that up for Claude Models on Google Cloud (Anthropic managed)?*

Pass a token provider, a function or token source that returns an access token, when you create the client. In Python:

```python
from anthropic import AnthropicGoogleCloud

def get_token():
    ...  # return a valid Google access token

client = AnthropicGoogleCloud(token_provider=get_token)
```

TypeScript names the option `bearerTokenProvider`, PHP `tokenProvider`, Java `.bearerTokenSupplier()`, C# `GoogleCloudClientOptions.TokenProvider`, and Rust `Auth::token_provider()`.

The client asks the provider for a token on every request. Caching and refreshing are your responsibility, so keep the token inside `get_token` and renew it there if you don't want to hit the broker each time. Go is the exception: its `TokenSource` option caches until expiry.